A 400 error triggered by `eager_input_streaming` on Claude Models on Google Cloud (Anthropic managed) has a simple remedy, which is to omit the field. The platform's status for the underlying feature is still "Yes", so a developer can try the field and drop it only when the 400 appears. That feature is called fine-grained tool streaming.